**Q: My understanding is that the Enterprise Search plugin reaches each tool over MCP, so to cover another system I'd add it in my MCP settings. Is that right?**

Yes. In Anthropic's Enterprise Search plugin, part of the knowledge-work-plugins repository, each source is an MCP connection. A source is one of your company's tools that Claude can search, such as chat, email, cloud storage, a wiki, a project management tool, a CRM or a ticketing system.

You expand what Claude can search by adding more sources in your MCP settings. The plugin's README ties this directly to result quality: "The more sources you connect via MCP, the more complete your search results." Any combination of sources can be connected.